**Does "limited" networking rule out installing dependencies? (Claude Managed Agents, Go)**

*I've avoided limited networking on our cloud environment because I assumed the agent couldn't install packages or reach our MCP server under it. True?*

That assumption is mistaken: limited networking has a switch for each. In the Go SDK, you select it with the `OfLimited` variant of `anthropic.BetaCloudConfigParamsNetworkingUnion`. That variant takes an `anthropic.BetaLimitedNetworkParams`, which has two boolean fields. `AllowPackageManagers` permits package managers, and `AllowMCPServers` permits MCP servers. Set each one with the `anthropic.Bool` helper:

```go
Networking: anthropic.BetaCloudConfigParamsNetworkingUnion{
    OfLimited: &anthropic.BetaLimitedNetworkParams{
        AllowPackageManagers: anthropic.Bool(true),
        AllowMCPServers:      anthropic.Bool(true),
    },
},
```

This block goes in `anthropic.BetaCloudConfigParams`, the cloud configuration you pass to `client.Beta.Environments.New`.